`allowManagedHooksOnly`, set to `true` in the organization's Enterprise Admin Console JSON, limits the bypass that mods create in Claude Code:

```json
{
  "allowManagedHooksOnly": true
}
```

A mod runs code as the developer, whether it arrives in an installed plugin, is loaded with `--plugin-dir`, or is written by Claude. Deny rules, **Disabled built-in tools** and **Built-in tool policy** don't apply to the mod's own actions. The key has a wider effect as well: it stops developers' own hooks, plus the hooks and mods in plugins that developers add, even plugins from your **Plugin marketplaces**.